**Worked example: getting a prompt change into the demo agent's runtime**

Suppose a developer working from Anthropic's archived `riv2025-long-horizon-coding-agent-demo` (the AWS re:Invent 2025 long-horizon coding agent) has just checked out commit `3744400` and wants the next run to use it.

According to the project's `CLAUDE.md`, that commit enforced a CDK-first deployment flow, in which infrastructure written with the AWS CDK is deployed before the full backend handlers are written. It edited the prompts in `prompts/system_prompt.txt`, `prompts/canopy/system_prompt.txt` and `claude_code.py`. Every SSM (AWS Systems Manager) command gained the previously missing `--region us-east-1`. In `claude_code.py`, the initial message came to include "WAIT for CI/CD deployment" and "Do NOT proceed until status=succeeded". The continuation message was cut down to checking deploy-state, the deployment status in SSM, and wiring `VITE_API_URL` when it is missing.

A new test begins with `make reset`. The developer should expect it to wipe all state: the `agent-runtime` branch is deleted, SSM is cleared and S3 is emptied.

Prompts are baked into the Docker image, so the edit calls for a rebuild. `make show-config` supplies the URI of the ECR image registry.

```bash
make reset
make show-config
aws ecr get-login-password --region us-east-1 | docker login --username AWS --password-stdin <ECR_URI>
docker build --platform linux/arm64 -t <ECR_URI>:latest .
docker push <ECR_URI>:latest
make update-runtime-env
make get-runtime
```

The `update-runtime-env` target makes the runtime take up the pushed image and its environment variables. The developer then waits roughly 15-20 seconds, checking `make get-runtime` until it reports `"status": "READY"`.